Set Workspace Rate Limits, the Claude API endpoint at `POST /v1/organizations/workspaces/{workspace_id}/rate_limits/{rate_limit_id}`, stores a workspace override even when its value is higher than the organization's own limit. Storing it does not raise what the workspace can use. The organization limit still applies, so the lower of the workspace override and the organization limit is the one enforced.